**How to scope Claude Code features in an Enterprise custom role**

These steps apply to Enterprise plan organizations and to members whose role is set to "Custom." Open the role under Organization settings > Roles and go to its Capabilities tab.

1. **Decide on dynamic workflows.** Claude Code dynamic workflows let Claude run large engineering tasks, such as migrations and audits, from start to finish in a single session. They are on for the whole organization by default. One run can last hours and use more tokens than a typical session, so choose which roles need them. The capability is additive: members on custom roles can use it only if a role grants it. To restrict a group, leave it off in that group's role.

2. **Turn workflows off everywhere if no one should have them.** An owner can toggle Workflows off in Organization settings > Claude Code. Alternatively, add `"disableWorkflows": true` to your managed settings in managed-settings.json.

3. **Review cloud sessions and remote control.** A role that already granted Claude Code has both Claude Code cloud sessions and Claude Code remote control switched on, which keeps users' access unchanged. Either one can be turned off under Claude Code on the Capabilities tab. Remote control requires cloud sessions.

4. **Set Artifacts.** Grant it if members should create and publish artifacts from Claude Code or Cowork and share them inside the organization. Without it, they can't create, edit, publish, or share artifacts, though they can open shared ones, comment, and change their data up to Contributor access.